The `tools` parameter, `tool_use` content blocks and `tool_result` content blocks are the places where tool use adds tokens to Claude API traffic. The `tools` parameter of a request contributes the tool names, descriptions and schemas. The `tool_use` blocks count where they appear, which is in both requests and responses. The `tool_result` blocks appear in requests and add their tokens there. Tool use requests are priced on input and output tokens, so all three affect cost.